In Claude Managed Agents, `web_search` belongs to the agent toolset and is active by default as soon as that toolset is added. The toolset's `web_search` entry accepts domain lists and `user_location`. Three options are unavailable for web search in Managed Agents: `max_uses`, `citations` and `cache_control`.